A subagent, the specialized assistant available in Claude Code and the Claude Agent SDK, operates with its own configuration. The user defines what it does, how it approaches problems and which tools it can access. Anthropic's "Skills explained" guide (March 5, 2026) describes two ways work reaches it: Claude automatically delegates tasks to appropriate subagents based on their descriptions, or the user explicitly requests a specific one.